**Can't find an outcome parameter on `sessions.create()` in Claude Managed Agents. Where does it go?**

There is no such field. An outcome, meaning a task and rubric that the agent iterates against under a grader, is defined by an event. Create a normal session, then send it a `user.define_outcome` event. With the Python SDK's beta sessions API, given an existing `session` and your Markdown rubric in `RUBRIC_MD`:

```python
client.beta.sessions.events.send(
    session_id=session.id,
    events=[{
        "type": "user.define_outcome",
        "description": "Build a DCF model for Costco in .xlsx",
        "rubric": {"type": "text", "content": RUBRIC_MD},
    }],
)
```

The same event can also travel in the session's `initial_events` array at creation, but it remains an event there too.